When `session.status_run_started` fires in a webhook-triggered deployment of Claude Managed Agents (beta), it signals your handler to start the self-hosted worker. The handler does not take its work from the delivery alone. It drains the environment's work queue, meaning that it claims the items waiting there, and passes every claimed item to the SDK's per-item method. That method is spelled `handle_item()` in Python, `handleItem()` in TypeScript, and `HandleItem()` in Go. Webhook triggering needs one of those SDK workers or your own implementation, since the `ant` CLI lacks it.